Three event planners start a private Slack conversation among themselves, add Claude, and ask it to check a vendor tracker they use daily in their #events channel. Claude can't reach the tracker there, although it can in the channel.

The conversation is a group DM, a Slack conversation among several people that includes Claude. Claude Tag, which is Claude working in Slack on Team and Enterprise plans, treats a group DM like a channel and acts with its own service accounts. Its access there is the workspace's and the organization's, not any one channel's, so a connection attached only to #events doesn't carry over. The planners can take the request back to #events. Work in a group DM bills to the organization. One exception applies to identity: when a member's own connectors serve their request, that work runs with their permissions and under their name.